**Q: If we collapse everything into one agent loop, can each team just keep editing the prompt and adding tools on its own?**

Anthropic advises against that. In "Building agents: When to fold subagents into your main agent loop" (October 22, 2026), it says one central team should own end-to-end quality and the system prompt, and should vet every new tool and eval before it ships. Keeping that team small helps iteration move quickly and lowers coordination cost across a large organization. Anthropic also warns that the single loop design requires discipline. You need a carefully managed system prompt, skill and tool descriptions that trigger at the right times, and deliberate handling of context windows, memory, and note-taking.